**Worked example: handling a new export with Google Sheets Skills - Automations.app**

Suppose an analyst receives a new CSV export each month, still holds the previous month's export, and wants to end up with a tidy tracker in Google Sheets. Three skills from Google Sheets Skills - Automations.app fit the stages of this job. The plugin comes from Automations.app, sits in the Databases category of the Claude marketplace, and is described in its listing as 12 Google Sheets skills. Imports, cleanup and validation are among the listed topics, alongside formulas, QUERY, lookups, pivots, dashboards, forecasts, audits and read-only Sheets API planning.

1. **Bring the file in and compare it with the last one.** The google-sheets-csv-import-and-reconciliation skill is meant for planning an import into Google Sheets and reconciling the new export with a prior one. The listing says that an auditable raw snapshot is kept during this work.

2. **Fix the mess.** If the analyst's export has blank cells, repeated rows or inconsistent dates, the relevant skill is google-sheets-data-cleaning. It cleans messy exports with rules that are reproducible, and those rules cover four things: types, dates, blanks and duplicate rows.

3. **Design the tracker.** For the sheet in which the analyst follows the work, google-sheets-data-validation applies. This skill designs Google Sheets trackers that use validation rules, dropdowns and conditional formatting.

The order of the steps belongs to this example only. The listing describes the purpose of each of the three skills individually.